**Testing: no exemption for invoiced owners**

**Testing** is the Claude Console status of a Linked billing app (Claude Platform OAuth beta) that hasn't been published. It works the same way for an organization on invoiced billing, which Anthropic invoices for API usage and which buys no prepaid credits. Only people on the app's **Test users** list can link, and each must set a monthly spend cap of $50 USD or less. A spend cap limits what the app owner can bill that customer each month. Invoiced billing changes things only after this phase.